A veterinary clinic's scheduling agent is supposed to remember each pet's history between calls. Its developer subscribes to the session's events and waits for an error whenever those notes fail to load or save. None ever arrives, although the notes are sometimes plainly stale.

She is looking in the wrong place. The agent runs on Claude Managed Agents (beta) in a self-hosted environment, where her own worker process executes tools and keeps memory stores in step. A memory store is a set of files held by Anthropic, which the SDK's `EnvironmentWorker` (Python, TypeScript or Go) downloads under `/mnt/memory` and syncs on an interval. When a mount or a background sync fails, the worker writes the failure to its log and tells the session nothing. Her alerts therefore have to read the worker's log output, since the session will not carry these failures.